`authentication_error` (401) and `permission_error` (403) are the two key-related errors of the Compliance API's Security posture endpoint, `GET /v1/compliance/organizations/{organization_id}/security_posture`. The 401 means that the key is missing, is not recognized, or is neither a Compliance Access Key nor an Admin API key; send a valid Compliance Access Key in `x-api-key`. The 403 means that the key may not call the endpoint, usually because it has neither `read:compliance_org_data` nor `read:org_audit`; use a key with either scope. A key holding only `read:compliance_user_data` gets the 403 as well.